A summary that breaks off midway can still come back from a Claude API Message Batch labeled as a success, and so can a refusal. In the Ruby SDK, both kinds of reply have the result type `:succeeded`, the same Symbol that a full answer has. A program that saves batch output should look at why each message stopped, which is recorded in `result.message.stop_reason`.

```ruby
result = entry.result
if result.type == :succeeded
  reasons[entry.custom_id] = result.message.stop_reason
end
```

Here `entry` is one item from `results_streaming`, and `reasons` is a hash keyed by request.